For a short check of a Zoom Windows Meeting SDK integration, whether as a preflight or while debugging, the partner-built Zoom plugin for Claude supplies a checklist sized at 5 minutes. It ships with the plugin's Windows skill, `zoom-meeting-sdk-windows`, which covers native C++ integrations and headless bots, and the file that contains the checklist is `RUNBOOK.md`.